**Pairing session: why a Linked billing back end holds two JWT files**

*Priya is showing Tomás the configuration of their Linked billing integration. Linked billing is in beta on the Claude API and lets their app charge API requests to a customer's Claude organization.*

**Tomás:** I see two token files. Is one left over?

**Priya:** Both are in use. The file in `ANTHROPIC_IDENTITY_TOKEN_FILE` holds the federation JWT. It's one of our operator service account's federation settings, the environment variables that SDK and CLI calls read. The operator service account is the identity our back end uses for billed requests.

**Tomás:** And `CLIENT_ASSERTION_FILE`?

**Priya:** That points to the client assertion, which goes with requests to `auth.claude.com`. Our identity provider issues it as a JWT for the app's **Expected audience**.

**Tomás:** Couldn't one JWT do both jobs?

**Priya:** Usually not. The two tokens tend to need different audiences, so we keep them in separate files.

**Tomás:** Why does this Python helper open the file on every call? I would have loaded it at import.

```python
import os

def client_assertion() -> str:
    with open(os.environ["CLIENT_ASSERTION_FILE"]) as f:
        return f.read().strip()
```

**Priya:** The JWT in there rotates. Anthropic's samples read the file for each request for that reason, and we do the same. Samples that don't use the file have the placeholder `YOUR_CLIENT_ASSERTION_JWT`, which you replace with the token.

**Tomás:** What if I want to try the Claude API with cURL?

**Priya:** That takes a third credential, the service account's access token, in `ANTHROPIC_AUTH_TOKEN`. Whichever sample you run, swap in our client ID and redirect URI, which are on the app's page in the Claude Console.